**How do I pass one value versus several into a Claude Code slash command?**

Anthropic's plugin-dev plugin gives a pattern for each case in its command-development skill. For file operations and targeted actions, the single-argument pattern documents one input and uses it as `$1`:

```markdown
---
argument-hint: [target]
---

Process $1...
```

Workflows, deployments and comparisons call for the multiple-argument pattern, which uses three numbered placeholders:

```markdown
---
argument-hint: [source] [target] [options]
---

Process $1 to $2 with $3...
```

`$1`, `$2` and `$3` are positional arguments, matched to the values in the order they are typed. The `argument-hint` frontmatter field documents what each position is supposed to hold.